**Why Quantitative Research Suits Claude Code**

Anthropic's guide "The AI Investment Firm" includes quantitative research among the front-office functions it covers, and it calls the discipline a natural fit for Claude Code. Three reasons support that judgment. Most of a quantitative researcher's work is writing and running code. The data involved is structured. The feedback loop is a backtest, meaning a test of an idea on historical data.

According to the guide, researchers use Claude Code in several ways. They work with it against their internal libraries and backtesters, the tools that run those historical tests. They hand it papers to replicate. Increasingly, they also run fleets of agents that generate, implement, and score signals, the candidate trading ideas that a researcher expresses in code and tests.

The guide groups this activity into four main use cases:

1. Exploring and backtesting signals in the firm's data and tools
2. Replicating papers on internal data
3. Running the research loop with agents
4. Querying an analyst assistant in plain English

The outcome the guide describes is a shift in where researchers put their hours. Because Claude handles more of the data exploration, feature engineering, and testing, researchers spend more of their time judging which ideas deserve capital. The guide adds a point about statistical discipline: every trial is logged, so the statistics that get reported are adjusted for the number of tests run.